Beekeeping supply shops offer their buyers a hive-care adviser that runs on Claude Models on Google Cloud (Anthropic managed). The developer wants one record per shop and plans to open a separate Anthropic account and generate a key for the job.

Neither step is part of the setup. User profiles, which let requests be attributed to end customers such as these shops, are created in the company's own organization on Claude Models on Google Cloud (Anthropic managed). Authentication uses Google Cloud credentials, not an API key. There are two ways to make the calls: the latest version of the SDK client for Claude Models on Google Cloud (Anthropic managed), or the organization-level base URL. When this organization creates the profiles, nothing has to be linked first. Each later request carries the shop's ID in the `anthropic-user-profile-id` header. The Google managed offering follows different rules.